An expired OAuth token needs care when Claude Code runs `ant` (the Anthropic CLI) with the Bash sandbox enabled. A call inside the sandbox has no way to save the renewed token, which can cost the user a fresh sign-in. Check `expires` in the output of `ant auth status`. If that moment is already past, the user should run one command outside the sandbox before any sandboxed `ant` call. Prefixing a command with `!` does that, so the line to type is `! ant models list`.